**Reference card: four uses of `role: "system"` inside a Claude Messages API conversation**

Select Claude models, such as Claude Fable 5.1 and Claude Haiku 5.5, accept system messages inside the `messages` array. What a message holds decides where it can go. A paused turn, in the table below, is an `assistant` turn that ends in a server tool result.

| Use | What it holds | First in `messages`? | Directly after a paused turn? |
| --- | --- | --- | --- |
| Lasting instruction | `text` blocks | No | Yes |
| Tool change (beta) | `tool_addition` or `tool_removal` blocks | No | No |
| Effort-only | Empty content that only sets the effort level | Yes | Yes |
| Turn-scoped (beta header) | Text with `clear_at: "next_user_message"` | No | Yes |

**Opening position.** No system message with content can open the array. Use the top-level `system` field for instructions that hold from the start.

**Tool changes.** When a turn is paused, resume it first. The tool change then travels in the next `system` message.

**Effort-only messages.** Nothing renders where such a message sits, and its rules are looser: it can lead the array or come after a turn of any kind. It still has to be added after everything that was already sent.

**Turn-scoped messages.** These stop rendering once a later user message exists, and they require the `mid-conversation-system-clear-at-2026-08-21` beta header. They cannot include `tool_addition`, `tool_removal`, `output_config` or `cache_control`, so a tool change or an `output_config` needs a separate `role: "system"` message without `clear_at`. A cleared message remains part of the history, and every later request has to resend it byte-for-byte.